The developer of a digital notebook for undergraduate physics labs is drafting a system prompt that tells Claude which software it may rely on for curve fits, symbolic derivations and plots. The answer is the pre-installed set in the sandbox of Claude's code execution tool:

- Data science: pandas, numpy, scipy, scikit-learn, statsmodels
- Math and computing: sympy, mpmath
- Visualization: matplotlib, seaborn
- Utilities: tqdm, python-dateutil, pytz, joblib

Command-line tools are present too, among them sqlite, rg (ripgrep), fd, bc, unzip, unrar and 7zip, so a zipped folder of sensor readings can be unpacked with a Bash command before the analysis starts. The prompt should name only pre-installed software. The container has no internet access, which prevents Claude from downloading or installing any additional package at runtime.